`stop_reason: "tool_use"` is what any Claude API response reports when a client `tool_use` block, a call your code must execute, is waiting for an answer. Such a response never says `pause_turn`, even if an unrun server tool call sits beside the client call. Continue it by sending the response back as the assistant message, followed by a new user message with the client `tool_result` blocks. In the Python SDK:

```python
messages = [
    *messages,
    {"role": "assistant", "content": response.content},
    {"role": "user", "content": tool_results},
]
```